**CLAUDE.md for Claude Agent SDK agents**

CLAUDE.md is the feature to use in the Claude Agent SDK when an agent should always follow a set of project conventions. The file holds persistent context such as coding conventions, build commands, and architecture decisions. Setting `settingSources: ["project"]` loads it automatically, from `<cwd>/CLAUDE.md` or `<cwd>/.claude/CLAUDE.md`, at session start. In TypeScript:

```typescript
options: {
  settingSources: ["project"]
}
```